**Q: My Rust code can't find `match` on a Claude Tag domain entry, and a Java teammate can't find `read_only`. Were these fields removed?**

The fields exist, but several SDKs name them differently from the JSON names in the Claude Tag API (beta, Claude Enterprise organizations only). Rust calls `match` `request_match`, and Java calls `read_only` `readOnly`. These four fields vary as follows:

| API field | SDK names |
| --- | --- |
| `match` | `Match` in C# and Go; `request_match` in Rust |
| `action` | `Action` in C# and Go |
| `methods` | `Methods` in C# and Go; `http_methods` in Ruby |
| `read_only` | `readOnly` in Java and PHP; `ReadOnly` in C# and Go |

Nested names follow the parent, so `match.condition` is `request_match.condition` in Rust and `Match.Condition` in C# and Go.